In his second semester of computer science, a student keeps handing in Java assignments that break over a missing brace or semicolon. He also forgets what library methods do and keeps leaving his work to look them up. He uses Claude Code and asks whether anything can flag mistakes as he goes and put documentation closer to hand.

The Java LSP (Eclipse JDT.LS) plugin from the Claude marketplace fits both needs. It connects the Eclipse JDT Language Server to Claude Code and provides real-time code intelligence, which includes syntax error detection, code completion with Javadoc hovers, and semantic highlighting. Syntax error detection addresses the broken assignments, and the Javadoc hovers supply Java API documentation alongside completions. After installation, the language server activates automatically on `.java` files, provided he has Java 17+ (JDK) and the `jdtls` binary.